Structured outputs and tools defined with `strict: true` share a mechanism on the Claude API that matters for HIPAA readiness. The API compiles the JSON schemas you supply into grammars, and it caches those grammars separately from message content. These cached schemas do not receive the same protections for protected health information (PHI) that prompts and responses receive. A schema and a message in one request are therefore handled under different levels of PHI protection.